A `user.tool_confirmation` event is the reply a Claude Managed Agents client gives when a tool call needs a decision. The trigger is an `agent.tool_use`, `agent.mcp_tool_use` or `agent.custom_tool_use` event on the session stream with `evaluated_permission === 'ask'`. In the reply, `tool_use_id` holds the `event.id` of that triggering event, which typically looks like `sevt_...` and is never a `toolu_...` ID. The `result` field holds `'allow'` or `'deny'`. In TypeScript:

```ts
await client.beta.sessions.events.send(session.id, {
  events: [{
    type: 'user.tool_confirmation',
    tool_use_id: event.id,
    result: 'allow',
  }],
})
```